**Q: A teammate told me "legacy" means dead. Did our `claude-opus-5-5` calls just stop working?**

No. Claude Opus 5.5, whose model ID is `claude-opus-5-5`, carries the lifecycle status "Active (legacy)", and both halves of that label matter. "Active" reflects that the model is still available, so you can keep sending requests to it. "Legacy" reflects that it is no longer the current model in the Opus line; that position now belongs to Claude Opus 5.6.

Anthropic's suggestion is that you consider migrating to Claude Opus 5.6, and it publishes a migration guide covering what changes when you move from Claude Opus 5.5. As for timing, retirement of Claude Opus 5.5 will come no sooner than September 22, 2027.